**What's the sequence, start to finish, for getting an AWS account set up as an EFS platform on Amazon Bedrock? And which Region?**

An Enterprise Frontier Safeguards (EFS) platform serves Claude to its own end customers through Bedrock. There are four stages, in this order:

1. Apply.
2. Wait for Anthropic's approval.
3. Turn off EFS and Enterprise Data Controls for the AWS account. This could also end the account's zero data retention, so don't use an account that has it.
4. Enroll in the `anthropic-efs-platform` program.

Every `aws bedrock` trusted access program command along the way passes `--region us-east-1`. The last one looks like this:

```bash
aws bedrock put-trusted-access-program-account-enrollment \
  --program-identifier anthropic-efs-platform \
  --opt-in enabled \
  --region us-east-1
```

After enrollment, you move on to buckets, keys and onboarding end customers.